# Questions about existing rollup rules in TRES Finance

These answers follow the tres-rollup-rules skill in the TRES Finance plugin for Claude Code. A rollup rule consolidates repetitive sub-transactions into one entry per day or month.

**How is a rule's definition retrieved?**
During the inventory step, Claude queries `subTransactionRollupRule { totalCount results { id name interval status startDate endDate createdBy lastSuccessfulRunAt rule } }`. This returns each rule's id, name, interval, status, dates, creator and last successful run.

**Where are the wallet, asset and direction stored?**
They sit inside `rule`, a JSON config whose keys include `internal_account_id`, `asset_id`, `platform`, `balance_factor` and `fees`.

**How can the output of one rule be seen?**
Query sub-transactions with a rollup type and the rule's id together:

```graphql
subTransaction(type_In: ["rollup","rollup_fee"], typeId: "<rule_id>")
```

**Can `typeId` be used alone for that purpose?**
It cannot, because `typeId` refers to the rollup rule id only when a rollup `type` accompanies it.

**How are existing rollups kept out of the search for new rules?**
The skill tells Claude to include `excludeRollups: true` in all discovery and count queries. The flag removes ROLLUP and ROLLUP_FEE sub-transactions, so the numbers show what a new rule would really capture, in line with how the rollup engine itself selects.

**What goes wrong without that flag?**
Any group that a prior rule has already rolled up gets counted twice.

**Would `onlyRollup: false` work instead?**
It would not. According to the skill, that argument is a no-op and leaves the rolled-up sub-transactions in the results.